Amazon Bedrock, Amazon Bedrock (bedrock-runtime), Claude Models on Google Cloud (Google managed), and Microsoft Foundry all support Claude's prompt caching through the Messages API. On each of these four platforms the status is Available, and it covers all models. Prompt caching lets the API resume from a prompt prefix that was cached earlier, which reduces processing time and cost for repeated content. On the Messages API it is opt-in, enabled with the `cache_control` field at the top level of a request or on blocks.